The anthropics/claude-ai-mcp repository on GitHub is a place for announcements and community feedback about MCP integration in Claude.ai, according to its security policy, the file SECURITY.md. MCP stands for Model Context Protocol. Although the repository is built for feedback, the policy keeps security vulnerabilities out of its public channels.

Anyone who discovers a security vulnerability related to Claude.ai or MCP integration is asked to report it through Anthropic's responsible disclosure program, found at https://www.anthropic.com/responsible-disclosure. The policy states the prohibition directly: "Please do not report security vulnerabilities through public GitHub issues."

Under its Scope heading, SECURITY.md names three kinds of security issue that should be reported. The first is a vulnerability in Claude.ai's MCP Connector. The second is a bypass of authentication or authorization in an MCP integration. The third is data exposure through MCP tools or resources. The policy introduces these three with the word "include."

A person who finds that an MCP integration's authorization can be bypassed therefore has an in-scope finding, and the route for it is the responsible disclosure program. The repository's public issues, which its README offers for bug reports and feature requests, are the wrong place for such a report.